**Three hours into an unattended refactor, my Claude Fable 5 agent produced a migration script the requester needed right away. Must it finish its turn to deliver that?**

No. Give long, asynchronous agents a send-to-user tool, a client-side tool that delivers a message verbatim while the turn continues. When Claude Fable 5 calls it, display the input in your UI and return a simple acknowledgement as the tool result. Tool inputs are never summarized, so the script arrives intact.

```json
{
  "name": "send_to_user",
  "description": "Display a message directly to the user. Use this for progress updates, partial results, or content the user must see exactly as written before the task finishes.",
  "input_schema": {
    "type": "object",
    "properties": {
      "message": {
        "type": "string",
        "description": "The content to display to the user."
      }
    },
    "required": ["message"]
  }
}
```

Also tell the model in the system prompt when to call it, because Claude Fable 5 rarely does so unprompted. Keep narration and internal reasoning out of this tool.